An integration contractor is wiring up the back-office assistant for a homeware seller and worries that he must copy every variable from his shell into the agent's settings so nothing gets lost.

He only needs to list the platform variables. In Anthropic's commerce-agents repository, `make_options()` returns a pair, `(options, toolset)`. It comes from `shopping_agent_sdk` for the customer-facing role and from `merchant_agent_sdk` for the merchant role. Platform variables go into `options.env` before the client is opened with `ClaudeSDKClient(options=options)`. Because the SDK overlays `env` on the inherited environment, whatever the process already has stays in place.

```python
from claude_agent_sdk import ClaudeSDKClient
from merchant_agent_sdk import make_options

options, toolset = make_options()
options.env.update({"ANTHROPIC_BASE_URL": "https://llm-gateway.internal.example"})
async with ClaudeSDKClient(options=options) as client:
    ...
```

Order matters: the update comes first, then the client opens.